Two companies' terms are in play when an application reaches Claude by way of Microsoft Foundry, and choosing Hosted on Azure over Hosted on Anthropic changes neither. Microsoft's terms cover your use of Foundry itself. Anthropic's side depends on your contract. If you negotiated an agreement with Anthropic and Foundry is within its scope, read that agreement for data use. Otherwise, read the Commercial Terms of Service (https://www.anthropic.com/legal/commercial-terms) together with the Data Processing Addendum (https://www.anthropic.com/legal/data-processing-addendum), which are Anthropic's standard data use terms.